Rosa runs operations for a landscaping company that pays for Claude. Before the spring season she wants three things: a place to sketch ideas with her crew leads, a grid for costs, and a way to show the owners the company's numbers.

Anthropic's November 10, 2026 launch covers all three needs. Claude Whiteboards, released in beta, is a shared board where a team brainstorms with Claude. Claude Sheets, also in beta, is a spreadsheet that Claude builds and edits with the user. On the same day Claude Dashboards became generally available under a new name, Claude Data, which adds data stories, certified queries, and live sharing.

All three are available on all paid plans, so Rosa's subscription includes them. For the numbers, Claude Data needs a data connector, such as a warehouse or CRM.